# Breakdown to Next Report: Chain 4 of Claude for Manufacturing

The Claude for Manufacturing plugin, published in Anthropic's anthropics/claude-plugins-official GitHub repository, includes a skill called `breakdown-to-next-report`. It is the plugin's Chain 4, and it links two other skills in order:

```
breakdown-diagnosis → daily-production-report
```

The first skill works out why a machine stopped. The second builds the production report. Run as a chain, they take a machine going down, produce a diagnosis, and place that diagnosis and its downtime in the downtime log and exceptions of the next morning's report.

The skill justifies itself in terms of MTTR, the mean time to repair. It claims that the largest component of MTTR is usually not the repair itself but working out what is actually wrong. The chain takes on that diagnostic part, and then makes sure the answer does not evaporate before the morning meeting.

The work proceeds in five steps:

1. A machine goes down.
2. The evidence about the failure is read together.
3. The likely causes are ranked.
4. The technician works through the ranked list at the machine.
5. The diagnosis and the resulting downtime feed into the next production report's downtime log and exceptions, by way of `daily-production-report`.

One rule sits above this order. Safety outranks the sequence: where a failure has a safety implication, the skill tells Claude to surface it first, ahead of any diagnosis. Its wording is "Never let a diagnosis suggestion precede a safety flag." A reader of the output therefore meets any safety concern before meeting a proposed cause.